Priya owns a bakery, and her ordering system drops a data file into a folder every night. She wonders what happens if that delivery quietly stops and her reports keep drawing on last week's file as though it were current.

A file produced on a timetable like this is a scheduled export, and the build-connector skill in Anthropic's Small Business plugin gives Claude a specific check for it. The instruction reads: "For scheduled exports, check the file's age. If it is older than the expected interval, say so." In Priya's case the expected interval is a day, so Claude would tell her when the file is older than that.

The check belongs to the skill's gotcha on silent failure. Its reasoning is that a connector that stops working without saying so produces confidently wrong output, which the owner then believes.